**Two practices for a better Claude Cowork draft**

"Add an example to match" and "ask it to flag uncertainty" are two practices for improving a draft from Claude Cowork, such as an interview debrief brief. For the first, drop an example you like into the working folder that Cowork reads from, and Cowork matches your structure and voice. For the second, add "flag anything you're not confident about" to the prompt, which shows you where to look first during review.